**Finding the container skill reference type after upgrading the C# SDK to 12.44.0**

C# code that reads a container skill reference (its `SkillID`, `Type` and `Version`) in beta Messages needs a different type name once it moves to release 12.44.0 of the Anthropic C# SDK, dated 2026-08-27. The old name was:

```text
Anthropic.Models.Beta.Messages.BetaSkill
```

References to the request-side `BetaSkillParams` need no edit, because that type kept its name. References to the old Messages type should be updated to its new name, `BetaContainerSkill`.